**The Cookbook RAG judge and partially correct answers**

Claude 3.5 Sonnet, acting as LLM judge in the recorded run of the Claude Cookbook's Retrieval Augmented Generation guide (July 2, 2024), set `<is_correct>` to false when a generated answer lacked a critical element of the reference answer, even if the rest was right. One answer described only one of the two expected ways to specify API parameters and failed. Another failed after it left out RLHF (reinforcement learning from human feedback) while explaining how the pretrained model differs from the Claude assistant.